Service application identities are the kind of Okta identity that gets federated to the Claude API. An organization whose backend job is represented in Okta as a service application can have that job authenticate to the Claude API on the strength of its Okta identity. The token involved is short-lived and comes from the organization's own provider, which in this case is Okta. Claude Platform calls the feature Workload Identity Federation, or WIF, and Okta acts as the identity provider within it.